To make a second repository review start from what the first one found, a Claude Agent SDK program resumes the earlier session instead of opening a new one. The Python recipe "Build a scheduled repository reviewer", published in the Claude Cookbook on August 26, 2026, did this by keeping the session id from run 1 and passing it to run 2 together with the follow-up schema. Its recorded output showed one id, `2d83a97b-27ff-403e-a067-2fb5b6474d9b`, on both summary lines. The link is made through two arguments of the recipe's own `run_review` helper:

```python
schema=FOLLOW_UP_REVIEW_SCHEMA,
resume_session_id=first.session_id,
```